A Go developer maintains an agent that tidies up a game studio's build artifacts. The agent reported that it could not finish a cleanup, and she wants a list of the actions that were blocked or held.

Claude Managed Agents (beta) shows this on tool call events. The `evaluated_permission` field is where to see tool calls that the server denied or paused. It appears on three event types: `agent.tool_use`, `agent.mcp_tool_use`, and `agent.custom_tool_use`.

Some SDKs spell the field differently:

| SDK | Field |
| --- | --- |
| Java, PHP | `evaluatedPermission` |
| C#, Go | `EvaluatedPermission` |

In Go, she lists the session's events and reads `EvaluatedPermission` on those three types. If the cleanup runs as a multiagent session, she also lists each thread's events so that her report covers the tool calls there.